**Budgeting requests across several jobs**

Dmitri maintains a monitoring job at an engineering firm on Claude Enterprise that polls plugin marketplace records. Another team runs its own script that reads and validates plugin data. Dmitri assumed each job had its own allowance and planned to poll as fast as a single job could.

That assumption is wrong. Get Plugin Marketplace (`GET /v1/organizations/plugin_marketplaces/{marketplace_id}`) in the Claude API's Plugins API is limited to 300 requests per minute, and all Plugins API `GET` and validation requests share that number. The limit is counted for the organization the key was created in. For a key with no organization of its own, it is counted for the parent organization.

If both teams' keys were created in the same organization, their calls draw on one pool, so Dmitri should agree on polling rates that total no more than 300 per minute.